Halfway through reviewing a vendor agreement, a commercial counsel wonders whether someone outside her company has already built a helper for this kind of task. She would rather not leave her work to go searching. The related-skills-surfacer in the Legal Builder Hub plugin, part of Anthropic's claude-for-legal GitHub repository, addresses this.

It runs inside other plugins. While she is doing a task, it checks whether the community has a relevant skill, so related community skills surface inside her other legal plugins. The hub re-reads her practice profile on each run of the surfacer, which means adjusting her practice type, industry or watched registries sharpens what it recommends.

She can also ask for suggestions directly, based on what she has been doing:

```
/legal-builder-hub:related-skills-surfacer
```